Catalog essays for an auction house run to several pages, and each request carries cached provenance notes. Two things annoy the developer when Claude refuses partway through an essay: resending to another model costs more than expected, and the good paragraphs already written get thrown away.

One token helps with both. Fallback credit (beta `fallback-credit-2026-07-01`, Messages API only) returns the token in the refusal's `stop_details`, and it has two uses:

- **A cheaper retry.** Whatever the first model read from its prompt cache is billed at the cache read price on the second model.
- **A finished answer.** If `fallback_has_prefill_claim` is `true`, the second model can pick up the partial essay. Append the refused `content` as a final assistant message, dropping tool calls that have no result and trimming trailing whitespace.

Both requests need the beta, and the retry goes to a permitted fallback model within 5 minutes.